**Delete External Storage (Claude API, beta)**

Delete External Storage deletes External Storage, a bucket registered from the organization's own cloud account through the Claude API:

```
DELETE /v1/organizations/external_storage/{external_storage_id}
```

Storage that is pending configuration, available, or active but never attached is deleted at once, unless an Enterprise Frontier Safeguards workspace policy lists it. Other storage gets a 400 that says what to do next.